# One login, step by step: a desktop photo organizer signs in with Claude

A desktop photo organizer uses signing in with Claude (beta, so details can change). It is a public client, which means it sends no client assertion. This timeline follows a single login.

**Before the first run.** The developer registered `http://127.0.0.1:*/callback` as a redirect URI. The asterisk in the port position accepts any port. Desktop and CLI apps of either client type can take the callback on `127.0.0.1`, `localhost`, or `[::1]`.

**The person clicks the sign-in button.** The app starts listening and gets port 53142. It also generates a `nonce`, a random value of no more than 512 characters. Sending one is recommended but not required.

**The authorization request goes out.** The app uses a standard request, placing its parameters in the query string of `https://auth.claude.com/oauth/authorize`. The values of interest are:

```text
redirect_uri=http://127.0.0.1:53142/callback
scope=openid email
nonce=<random value>
```

The port is the real one, not the asterisk. The app could instead have sent these parameters in the body of a pushed authorization request to `https://auth.claude.com/v1/oauth/par` and put the returned `request_uri` in the authorization URL. Public clients may use either style.

**The token request follows.** It goes to `https://auth.claude.com/v1/oauth/token`, which supports the `authorization_code` and `refresh_token` grants. The endpoint's authentication methods are `private_key_jwt`, `client_secret_post`, and `none`. Of the client authentication parameters, this app supplies `client_id` alone.

**The ID token comes back.** `auth.claude.com` has placed the `nonce` inside it. Because the app sent one, it has to check that value before treating the person as signed in.